Resources made with **Connect workload**, the Claude Console wizard for Workload Identity Federation (WIF), already exist in the organization when an infrastructure-as-code project starts. That covers issuers (registered OIDC providers), service accounts (non-human identities), and rules (bindings between the two). The Admin API's list endpoints reveal them, given an `org:admin` OAuth token. The next move is to import what the lists show into the infrastructure-as-code state instead of creating second copies.